"Build a Scheduled Repository Reviewer" is a standalone recipe in the Claude Agent SDK part of the anthropics/claude-cookbooks repository. It builds a read-only review agent that reviews a repository on a schedule. The agent resumes its session between runs, so a single full baseline review is followed by short follow-ups. The notebook runs the first two cycles by hand and finishes by putting the reviewer on a schedule with its companion script, `scheduled_review.py`.